`default_config` and `configs` are two members of the `agent_toolset_20260401` entry in a Claude Managed Agents agent (beta `managed-agents-2026-04-01`). The first is an object, and a setting such as `"permission_policy": {"type": "auto"}` is placed in it; under that policy a tool call can pause for the developer's approval. The second is an array of per-tool entries, each identified by `name`.

```json
{
  "type": "agent_toolset_20260401",
  "default_config": { "permission_policy": { "type": "auto" } },
  "configs": [
    { "name": "web_fetch", "enabled": false },
    { "name": "web_search", "enabled": false }
  ]
}
```